**Q: How fancy can my schema get for structured outputs in the Claude Agent SDK? I want a field limited to three values and some objects inside other objects, and I was afraid only flat key-value data would work.**

Flat data is not a requirement. Structured outputs in the Claude Agent SDK, in both TypeScript and Python, support standard JSON Schema features. These include all the basic types (object, array, string, number, boolean and null), `enum`, `const`, `required`, nested objects and `$ref` definitions. Use `enum` for the three-value field, and nest objects directly or inside arrays:

```python
schema = {
    "type": "object",
    "properties": {
        "steps": {
            "type": "array",
            "items": {
                "type": "object",
                "properties": {
                    "estimated_complexity": {
                        "type": "string",
                        "enum": ["low", "medium", "high"],
                    }
                },
                "required": ["estimated_complexity"],
            },
        }
    },
    "required": ["steps"],
}
```

Some limitations on JSON Schema support do apply, and the schema is validated as draft-07.